An IT administrator, Deshawn, gets a request from the design team, who want summaries of their Slack channel. He assumes he must first link some outside systems to the channel, and he puts the request at the bottom of his queue until he has a free afternoon.

He does not need to wait. The catch-up use case of Claude Tag, which summarizes Slack threads and channels, needs no connections. It works on Slack history alone, so there is nothing extra to link before the designers ask for a recap. As long as Claude is in their channel, one of them can post a message right away:

```text
@Claude catch me up on this channel since Monday.
```

Claude reads the channel history and posts the recap in that thread. An admin adds a connection when a channel is missing one, but catch-up prompts do not depend on that step.